A terminal that stays silent while a Claude Message Batch runs tells the operator nothing. A TypeScript polling loop can print the number of requests in processing on each pass, then close with totals for successes and errors when the batch ends. All of these numbers come from the `request_counts` object on the batch returned by `client.messages.batches.retrieve()`, where `client` is an `Anthropic` client and `messageBatch` is the submitted batch.

```typescript
let batch;
while (true) {
  batch = await client.messages.batches.retrieve(messageBatch.id);
  if (batch.processing_status === "ended") break;
  console.log(`processing: ${batch.request_counts.processing}`);
  await new Promise((resolve) => setTimeout(resolve, 60_000));
}
console.log(batch.request_counts.succeeded, batch.request_counts.errored);
```